The fto-triage skill in Anthropic's claude-for-legal ip-legal plugin delivers its freedom-to-operate triage as a memo, written to the matter folder or the practice outputs folder, with a work-product header chosen according to the user's role. The memo closes with recommended next steps and a willfulness note explaining that knowledge of specific patents factors into willfulness if the company proceeds without further counsel review. If the user's role is non-lawyer, the non-lawyer gate is added at the end too.